**`mid-conversation-system-clear-at-2026-08-21`**

`mid-conversation-system-clear-at-2026-08-21` is the beta header for turn-scoped system messages, released on Claude Platform on September 1, 2026. With it, a mid-conversation `role: "system"` message can set `clear_at: "next_user_message"`. The message renders for the current turn only and afterward stays in the history at no token cost. Per-turn reminders sent this way don't accumulate, and they don't invalidate the prompt cache or later thinking blocks.